Optimizing a skill's description takes some time, so Anthropic's skill-creator skill (claude-plugins-official repository on GitHub) has Claude launch the job in the background. Claude then checks the tail of the output every so often and reports which iteration is under way and how the scores look. The job is given the file of test queries, the path to the skill, the session's model ID, a limit of 5 iterations and a verbose flag. The module that does the work is `scripts.run_loop`:

```bash
python -m scripts.run_loop --eval-set <path-to-trigger-eval.json> --skill-path <path-to-skill> --model <model-id-powering-this-session> --max-iterations 5 --verbose
```